**Six feature flag operations over MCP**

Creating a feature flag, listing flags, updating them, resolving them, targeting them and archiving them are six jobs that Claude Code can carry out on the Spotify Confidence platform. The link between Claude Code and the platform is made by MCP servers, where MCP stands for Model Context Protocol. Both the connection and the six kinds of flag tool come with the Confidence plugin from the Claude plugin marketplace.